No notification reaches you from Anthropic when a customer ends their link to your app. A customer whom you bill through Linked billing (Claude Platform OAuth, beta) is free to disconnect whenever they choose, which means that your stored record of who is linked can go out of date unannounced. They do it themselves on their Linked platforms page, located at platform.claude.com/keys/linked-platforms.